**Q: Self-hosted Agent Proxy hooks: where do they live, and what limits apply to time and concurrency?**

Claude Code's self-hosted Agent Proxy finds its hooks folder through `SELF_HOSTED_AGENT_PROXY_HOOKS_DIR`, which takes an absolute path and has no default. A hooks folder that the proxy can't use makes `claude self-hosted-agent-proxy run` exit with status 2.

Two more environment variables limit the request hook. `SELF_HOSTED_AGENT_PROXY_HOOK_TIMEOUT_SEC` is how long one run may take, in whole seconds from 1 to 240, with a default of `30`. `SELF_HOSTED_AGENT_PROXY_HOOK_MAX_PROCESSES` is how many runs may be in progress at the same time, from 1 to 1024, with a default of `64`.

```bash
export SELF_HOSTED_AGENT_PROXY_HOOKS_DIR=/etc/agent-proxy/hooks
export SELF_HOSTED_AGENT_PROXY_HOOK_TIMEOUT_SEC=60
export SELF_HOSTED_AGENT_PROXY_HOOK_MAX_PROCESSES=128
```